**Which tools in Claude's Revolut X plugin cover balances and orders? I'd like the exact names.**

Five tools handle that part of the Revolut X plugin:

```
revx_get_balances
revx_get_active_orders
revx_get_historical_orders
revx_get_order
revx_get_order_fills
```

They correspond to what the plugin's marketplace listing says Claude can do for the signed-in user. Exchange balances come from `revx_get_balances`. Working and finished orders are covered by `revx_get_active_orders` and `revx_get_historical_orders`. To inspect a single order and its fills, Claude has `revx_get_order` and `revx_get_order_fills`. All five are lookups, since the plugin does not place, replace or cancel orders.